**Q: I assumed the setup command in the DataHub Skills plugin only stores login details, and that installing the command-line tool is left to me. Is that how it works?**

No. Installing the CLI (command-line interface) is one of the jobs that `/catalog-setup` handles. In the DataHub Skills plugin's Claude marketplace listing, the command is described as "Set up DataHub connection, install CLI, configure authentication and default scopes". That makes four things: it sets up the connection to DataHub, installs the CLI, configures authentication, and configures default scopes. The command is typed as:

```
/catalog-setup
```